**The capacity evidence sits near the start of the wait**

A tunnel client that has waited a long time for a slot on a Claude Enterprise MCP tunnel wrote its most useful line early on. Roughly the first minute of the wait is the only time it appears, and the client otherwise keeps repeating `relay authenticated`. Read the tunnel client's log without `--since` so the early part is included. On Helm, disregard an older match from a pod listed as `2/2` under `READY`. The line to search for is `relay reports this tunnel at capacity`.